So that agents would not begin each task from scratch, a persistent memory layer was planned for Warp's cloud platform. Suraj Gupta, Engineering Lead for Agent Quality, described the aim this way: "Whether you're using Claude Code, our own harness, or another agent platform, your memories carry forward." This cross-agent memory for teams running several agent harnesses was what Warp named as its next focus when Anthropic profiled the company.